RocketReach is a connector listed in the Claude marketplace. It lets a user find verified work emails, phone numbers and company data without leaving the conversation with Claude. The listing's tagline reads "Verified work emails and phones from 700M+ contacts," and the page has an "Add to Claude" button. The listing is at claude.com/marketplace/plugins/rocketreach-connector.